To have `claude-opus-5-6` describe a PNG without hosting or uploading it first, a Python program can put the encoded picture inside the request. The code below builds the image block and the text block, then passes them, image first, to `client.messages.create`. The source type that makes this work is `base64`, paired with `media_type` and `data`.

```python
image1_data = "iVBORw0KGgoAAAANSUhEUgAAAAEAAAABCAIAAACQd1PeAAAADElEQVR4nGP4z8AAAAMBAQDJ/pLvAAAAAElFTkSuQmCC"
content = [
    {"type": "image", "source": {"type": "base64", "media_type": "image/png", "data": image1_data}},
    {"type": "text", "text": "Describe this image."},
]

client = anthropic.Anthropic()
message = client.messages.create(
    model="claude-opus-5-6",
    max_tokens=1024,
    messages=[{"role": "user", "content": content}],
)
```